`cache_control` can't be attached to a thinking block, the kind of block that holds Claude's reasoning in the Claude API. A request that sets it on one gets a 400 error. The same status comes back when a thinking block appears inside a `user` message. Thinking blocks belong in the assistant message that repeats the response's `content`, with nothing changed.